A developer at an advisory firm wants Claude to hand back a finished buyout spreadsheet as a file, with no copy of Excel running anywhere in the process. The lbo-model skill, which completes LBO (Leveraged Buyout) templates and lives in Anthropic's anthropics/financial-services repository, has a path for generating a standalone .xlsx file with no live Excel session. It tells Claude to use Python with the openpyxl library and to write formulas as strings:

```python
ws["D20"] = "=B5*B6"
```

Before delivery, Claude is to run `recalc.py`. That step belongs to the standalone route only. When Claude runs inside Excel through Office JS, the skill says no separate recalc step is needed, because Excel handles calculation natively in the live workbook.